A Mac administrator at an architecture firm has been copying a JSON policy file to each laptop with a script, although the fleet is already enrolled in Jamf. She would rather ship the rules as she ships other device policy.

A macOS configuration profile fits. It delivers Claude Code managed settings in the `com.anthropic.claudecode` managed preferences domain, using the same top-level keys as `managed-settings.json`. Nested settings become dictionaries, and lists become plist arrays. Her existing file looks like this:

```json
{
  "permissions": {
    "deny": [
      "Read(./.env)",
      "Read(./secrets/**)"
    ],
    "disableBypassPermissionsMode": "disable"
  },
  "allowManagedPermissionRulesOnly": true
}
```

In the profile, `permissions` and `allowManagedPermissionRulesOnly` stay top-level keys, `permissions` is a dictionary, and `deny` is an array holding the two rules. Claude Code reads the profile at startup and checks it for changes every 30 minutes.